After offering to guide conversations in a new Model Context Protocol (MCP) discussion community, Jonas hesitates. He holds no official position in MCP, and nobody from the project's leadership has signed up to join him.

SEP-1302, an MCP proposal created on 2025-08-05, names two roles for an Interest Group, the group type that collects problems through discussion. A Facilitator is an informal role responsible for shepherding or speaking for the group. A Maintainer is an official representative from the MCP steering group, and not every group is required to have one. Facilitators and maintainers are responsible for organizing the group so that it meets expectations.

Jonas fits the Facilitator role, and his group can exist without a Maintainer. SEP-1302 has Final status and is preserved as a historical record without later changes.